**Leadership sees Agent Skills as just instruction files and wants to skip testing for the simple ones. How do I argue against that?**

Point out that a Skill can make an agent perform worse. That happens when it triggers incorrectly, conflicts with other Skills, or supplies poor instructions, and for that reason evaluation should be required before any Skill goes to production. Propose approval gates on five dimensions:

- **Triggering accuracy:** it activates for the right queries and stays inactive otherwise.
- **Isolation behavior:** it works correctly alone.
- **Coexistence:** adding it doesn't degrade other Skills.
- **Instruction following:** Claude follows its instructions accurately.
- **Output quality:** results are correct and useful.

The ask on authors is a suite of 3–5 representative queries per Skill.